A head of engineering at an online education company has three requests for any new review tool: developers should fix bugs without much back and forth, the tool should connect to the team's ticket tracker, and managers should have numbers to look at. CodeRabbit, the code review platform that uses Claude, has a feature for each, according to Anthropic's case study. Its one-click fixes enable rapid decision-making and faster bug resolution. Its ticketing integrations work with tools such as Jira and Linear and are described as enhancing workflow efficiency. For leadership, the platform delivers analytics dashboards and customizable reports, meant to support data-driven engineering decisions. If the company tracks its work in Jira or Linear, its tracker is one of the two that the case study names as examples.